"The Founder's Playbook: Building an AI-Native Startup," a guide from Anthropic, describes the MVP (minimum viable product) stage as fundamentally an evidence-gathering exercise, although plenty of founders treat it as a construction phase. What changes at this point is the object of the evidence. The founder is now collecting it about the solution instead of the problem space, and specifically about whether a real, identifiable group of people finds the solution valuable enough to use it, return to it, pay for it, and/or tell others about it.